Moving from an initial concept to a working application "far faster than traditional design approaches allow" is what teams are said to use one AI-powered application design tool for. The quoted wording and the claim belong to the tool's listing in the Claude marketplace on claude.com, which presents a connector for Claude. The tool described there is Pega Blueprint.